To report what an eval cost, the developer of a restaurant-menu translator adds up the token usage in `results.jsonl` and sends the figure to her manager. Several cases are missing from that file: Claude returned a translation for each, and then the grader crashed before scoring it.

Her total is too low, because those calls completed and were billed. In a Claude app eval, billed-but-failed spend is still spend. Attempts that fail before a scorable result exists are logged in the `errors.jsonl` sidecar, and each error row carries the attempt's `model` and `usage` when the call completed. Any spend accounting for the run should sum the `usage` on those error rows along with the usage in `results.jsonl`. This applies even when a later attempt at the same case succeeded, since every attempt counts in cost.